During a redeploy of the host that serves a self-hosted Claude Managed Agents environment through the `ant` CLI, work that is already in progress does not have to be cut off. The worker drains in-flight work before it quits, so the process may keep running for a while after being told to stop. Send SIGTERM or SIGINT to get this clean shutdown from `ant beta:worker poll`.